A legal operations manager worries that a polished-looking draft board approval will be forwarded to directors before any lawyer has read it.

The `/written-consent` skill in the corporate-legal plugin of Anthropic's claude-for-legal repository addresses this with a pre-execution note, a separate warning that Claude prepends to the consent draft. It reads:

> This is a draft for attorney review, not an executed consent. Executing it binds the entity and becomes a corporate record — a licensed attorney reviews, edits as needed, and takes professional responsibility before it goes out. Do not circulate for signature unreviewed.

The note isn't part of the consent itself, and the skill says to strip it before the consent is signed. In the manager's process, anyone who opens the unreviewed draft sees the warning first. A licensed attorney then reviews and edits the document, and the note comes off before directors sign.